Rafael writes his company's internal admin console in Java. He has been asked to manage from code where the organization's telemetry gets sent, and to add a button that tries out a destination. His copy of the Anthropic Java SDK is 2.71.0 and he finds nothing for either job.

Both arrived in version 2.72.0 of the Anthropic Java SDK, released on 2026-10-14. It added telemetry destinations to the Admin API, along with a telemetry destination test endpoint. Support for telemetry destinations outside beta followed in version 3.23.0 (2026-12-16).

Upgrading to 2.72.0 brings three other additions that Rafael may meet. The client gained a `followRedirects` request option. Agents in Managed Agents gained `execution_identity`. Spend limit lists gained the `organization_type_not_supported` error, which his console's spend page should be ready to handle.